**Q: Which credential for the Admin API calls that register and activate a customer's EFS bucket?**

Use the one described for authenticating storage requests in the Admin API steps for customer-owned storage. For an Amazon S3 bucket that's under Authenticate your requests, and for Google Cloud Storage it's under Authenticate your Cloud Storage requests. The calls that register and activate a customer-held Enterprise Frontier Safeguards (EFS) bucket, such as `POST /v1/organizations/external_storage`, are those same customer-owned storage calls with customer-specific settings. The credential that you used for customer onboarding calls is not the one to use here.